Traffic to `claude-opus-4-6` and traffic to `claude-opus-4-8` count against the same limits in Anthropic's sample response from the Rate Limits API endpoint `/v1/organizations/rate_limits`. So do requests to `claude-opus-4-5`, `claude-opus-4-5-20251101` and `claude-opus-4-7`. One entry covers all five strings, with one value each for `requests_per_minute`, `input_tokens_per_minute` and `output_tokens_per_minute`, rather than separate values per version. That entry is a `model_group`, a set of model versions with pooled limits, and its `display_name` reads "Claude Opus 4.x".